SCIM auto-provisioning settings and SAML attribute mapping for the Claude app are configured separately in the Google Admin console, on separate tabs within the same app. Each can pull the email from a different address field. Admins sometimes update one tab and miss the other, so both locations need to be verified. This matters for Claude Enterprise plans and Console organizations using SCIM provisioning, because Claude matches a login to a provisioned seat only when the two emails are identical.